`rate_limit_id` and `group.id` on a workspace entry both point to the matching organization entry in Anthropic's Claude Rate Limits API examples. For the "Claude Opus 4.x" group, the workspace entry's `rate_limit_id` is `rlt_016qriyigbdebqkzhMujdHkX`, the same string as the organization entry's `id`. The two entries also share the `group.id` value `rlg_01Kd5wMv8nSq2LcXy6tRfJ4b`. The keys differ in reach: an organization entry's own `id` is different for each organization, while a group's `id` is identical in every organization and never changes.